A payroll product's operator runs agents with no web access and adds a list of blocked sites to the server's settings "for later". After the restart, the web tools are available to agents, though nobody switched them on.

The explanation lies in how a self-hosted Claude Managed Agents server picks the default of `web_tools.enabled` (`CMA_WEB_TOOLS__ENABLED`). This setting controls whether agents can use the `web_search` and `web_fetch` tools. Its default is `false`, but as soon as another `web_tools` setting is set, the default becomes `true`. Adding `web_tools.blocked_domains` did that, and `web_tools.allowed_domains` or `web_tools.max_content_tokens` would have done the same.

To keep the list in place with the tools off, the operator writes `web_tools.enabled` explicitly as `false`. A team wanting the opposite, web tools with no other `web_tools` setting, sets it to `true`. Either edit takes effect after the servers restart.